**Sleep, updates, and shutdown with sessions running**

Putting your computer to sleep does not end Claude Code background sessions, but shutting it down stops the ones that are running. On wake, their processes pick up again, and the time asleep is not treated as idleness. An auto-update doesn't lose them either, since their state is kept on disk. The component that reconnects to sessions after sleep is the supervisor process behind agent view (`claude agents`, a research preview), and session state outlasts a restart of the supervisor too.